Vulcan Technologies (YC S25) is a startup that tackles the complexity of regulatory code. Tanner Jones, its CEO, and Aleksander Mekhanik co-founded it in April 2025, and neither had a traditional engineering background. Mekhanik had studied ML and mathematics in college. Jones had last programmed in a high school AP JavaScript class where code was written with pen and paper. Anthropic profiled the company in November 2025 as one of three YC startups building with Claude Code.